# Design review: a tool-using agent on the Claude API

These comments respond to a proposal for an agent that calls tools, trims its conversation history and supports several Claude models.

**1. The tool plan covers definitions only.** Tool use on the Claude API has three parts: the schema that defines each tool, the `tool_choice` options, and the handling of tool results. Please state which `tool_choice` option you intend and how results are processed. Claude Platform also supports async tools (asynchronous tool calls), so say whether you considered them.

**2. "Run without thinking on every model" is an assumption.** Thinking configuration differs from one model to the next. Some models can run without thinking, and the Models API is the way to check which. Add that check for each model on your list.

**3. History trimming ignores prefix checks.** Under preserved thinking, some edits to earlier turns are checked on some models. A failed check has one of two outcomes, and the model determines which. Because this agent targets several models, find out which are checked and write handling for both outcomes.

**4. The cost estimate counts on prompt caching without a caching plan.** Caching is controlled with `cache_control` and does bring pricing benefits. The proposal should name the cache duration it will use and compare the agent's planned changes with the ones that invalidate the cache. It launches requests concurrently, and concurrent-request timing is a documented pitfall. If you intend to pre-warm the cache, confirm what pre-warming rejects before you depend on it.